**Writing a runbook for cutting off Claude Enterprise access. Does step order matter?**

It does. Two actions keep a person out: removing them from the organization or, if the organization requires single sign-on, disabling their account in the identity provider. Disabling the account alone might not end sessions that are already open, so use this order:

1. Sign the person out of your identity provider.
2. Sign them out of Claude. The Admin API call, in beta, is `POST /v1/organizations/users/{user_id}/sign_out`.
3. Remove them with `DELETE /v1/organizations/users/{user_id}`, or disable their identity provider account.

Step 3 can't be skipped, because a signed-out member can sign in again right away. If your identity provider manages membership (SCIM provisioning), the API removal returns 400.